Asynchronous support is how Anthropic's team handles requests about Claude and Console accounts. Once a request reaches the team, a specialist investigates it and then writes back in the same conversation where it was raised. Response times are not uniform: they vary by the customer's plan and by the severity of the issue being reported.